Someone who wants to search and analyze billions of news articles and social posts from Claude can find a plugin for that purpose on the Claude marketplace. That plugin is called Meltwater, and its page is claude.com/marketplace/plugins/meltwater. One condition applies according to the listing: the user must hold an active Meltwater subscription.